Before using $8 input and $40 output per million tokens in a Google Cloud estimate for accelerated Claude Opus 5.6, check which of two similarly named platforms is involved. Those figures are valid for Claude Models on Google Cloud (Anthropic managed). They should not be assumed for Claude Models on Google Cloud (Google managed), because Google Cloud determines the rates on that platform, for Claude Opus 5.6 as well. The accelerated option, with up to 2.5x higher output tokens per second, is fast mode.